**Is the delegated agent's text being dropped under load?**

*Our Claude Managed Agents (beta) multiagent session shows smooth live text on the session-level stream until work passes to a subagent. Then no live text appears for that work. Is the server shedding deltas?*

Shedding does happen under load, but it isn't the explanation here. Event deltas, the `event_start` and `event_delta` previews of text still being generated, cover only the thread that a connection is reading. On the session-level stream, that is the primary thread. A child thread's previews are never cross-posted to it.

Open a second connection to the subagent's own stream and opt in again, because `event_deltas[]` applies per connection:

```text
GET /v1/sessions/{session_id}/threads/{thread_id}/stream?event_deltas%5B%5D=agent.message
```

Those previews are best effort too, so the buffered `agent.message` remains the record.